**What exactly is CodeWords, and who makes it?**

CodeWords is an AI workflow automation platform built by Agemo, a small software company based in Europe. Agemo built it on the Claude Platform, Anthropic's developer product for building with Claude models. The people it is designed for are non-technical users: they create automations by talking to a conversational AI in a chat and describing what they want. Anthropic published a customer case study about CodeWords under the title "CodeWords enables non-technical users to build workflow automations with Claude," which lists the company's industry as software, its size as small and its location as Europe.